**`/model` after a usage limit**

`/model` switches the model in Claude Code, and it gets you past some subscription limits but not others. The Opus limit and the Sonnet limit each cover only requests to that model family, so choosing a model outside the family lets you keep working. The session limit and the weekly limit are shared across all models, so changing models with `/model` does not restore access when either of those has been hit.